**Q: I figured the instrument-data-to-allotrope skill gives you a spreadsheet-style CSV unless you ask for something fancier. True?**

No, the default is ASM JSON. ASM stands for Allotrope Simple Model, and the JSON output is the full semantic structure, including ontology URIs. It validates against Allotrope schemas. The skill, which is part of the bio-research plugin in Anthropic's anthropics/knowledge-work-plugins repository, describes this format as best for three situations: LIMS (laboratory information management system) installations that expect ASM, data lakes, and long-term archival. A flattened CSV table is available as the alternative output, and both formats can be generated, but ASM JSON is the one marked as default.